`system` is the parameter for including a system prompt in a beta Claude Messages API request to `POST /v1/messages`. It is a top-level parameter, which places it in the request body at the same level as `messages` and `max_tokens`. The `messages` parameter, by comparison, holds the prior `user` and `assistant` conversational turns from which the model generates the next message.